**Q: My Zoom Meeting SDK app on Ubuntu segfaults as soon as it tries to authenticate. What's going on?**

According to the Zoom plugin's Meeting SDK Linux reference (anthropics/knowledge-work-plugins), a segmentation fault on AuthSDK is caused by an OpenSSL version incompatibility, because the SDK needs OpenSSL 1.1.x. The reference's Ubuntu fix downloads the package `libssl1.1_1.1.1f-1ubuntu2.20_amd64.deb` from security.ubuntu.com and installs it with `sudo dpkg -i`:

```bash
cd /tmp
wget http://security.ubuntu.com/ubuntu/pool/main/o/openssl/libssl1.1_1.1.1f-1ubuntu2.20_amd64.deb
sudo dpkg -i libssl1.1_1.1.1f-1ubuntu2.20_amd64.deb
```

These commands are given for Ubuntu specifically.